**Q: Do I have to build all the tooling for testing my Agent Skill myself, or does something already exist?**

Something exists. The `skill-creator` Skill automates much of the Agent Skill evaluation workflow, and you can find it at https://github.com/anthropics/skills/tree/main/skills/skill-creator. It covers four parts of the process: running evals (structured test runs of your skill), grading assertions (the verifiable pass/fail statements about each output), aggregating benchmarks (the summary statistics across runs), and presenting the results for human review. On that last part, it puts the results in front of a person, who looks at the actual outputs alongside the grades.